A shared HTTP helper is a convenient place to set anything that all Claude Enterprise Analytics API calls need. The API version is one such item. It travels with every request, including the second and later pages of a paginated report, and no endpoint is exempt. Pick a value from Anthropic's list of available API versions and have the helper attach it in the `anthropic-version` header.